A `system_changed` result usually leads back to string interpolation. Claude API cache diagnostics returns this type when the `system` parameter differs from the previous request, typically because a timestamp, request ID or other per-request value was placed in the system prompt. The fix has two parts: make the system prompt a byte-stable constant, and move the changing value into the `user` message about to be sent. In Python:

```python
SYSTEM = "You are an AI assistant analyzing a large document. <document>...</document>"
messages.append(
    {"role": "user", "content": f"Request ID: {request_id}\nSummarize section 2."}
)
```